An infrastructure lead at a game studio doesn't want requests to an internal build server described to Anthropic at all. Hiding single headers isn't enough, since the host and path would still be reported.

A request hook in the self-hosted Agent Proxy handles whole requests. Normally the proxy sends Anthropic a check describing each request before forwarding it. When the hook blocks a request or answers it itself, that request isn't sent to Anthropic. The hook runs for hosts other than `api.anthropic.com`, so it can't be used on calls to that host.

She should know two limits. What the hook returns can appear in the session's transcript, which reaches Anthropic. And what Claude writes in the session still reaches Anthropic too, so if Claude typed the build server's URL in the command that made the request, that command is not hidden by the hook.